**Relocating the MCP Inspector's OAuth state and secrets files**

To move both `oauth.json` (OAuth state) and `secrets.json` (secrets) into a directory of your choice, set `MCP_STORAGE_DIR`. All three MCP Inspector clients (web, CLI, TUI) and the experimental `mcpdo` connection client honor it. If only the OAuth state file should live elsewhere, the CLI, TUI and `mcpdo` accept a per-file path in `MCP_INSPECTOR_OAUTH_STATE_PATH`. With both variables set, the per-file path decides where OAuth state goes in those clients.